**Why a direct tool call by the agent never runs**

An agent tries to use one of its own tools directly, and three things follow: nothing runs, the developer sees no event, and the agent receives an error. The call was made outside a script, and it belonged inside one. A script, for its part, gets to a file, a network resource, or a credential solely by making a call. Both rules belong to async tools, a beta feature of Claude Managed Agents.